Every time Mateo edits his Claude Code mod, a JavaScript plugin that draws a bug tally in a pane, the module reloads and the tally drops to zero. He has also scattered `$.ui.invalidate('ui.render')` calls around, and the pane goes stale wherever he forgot one.

`$.state` solves both problems. It holds values for the length of a session and survives a module reload, which a module-level variable doesn't. It's also reactive: a `ui.render` hook, the function that returns what to draw, subscribes to each value that it reads. Claude Code redraws that render site, such as a pane, each time the value is written, with no `$.ui.invalidate` call.

```javascript
// In ui.render, where bugs is an atom (a named $.state value)
const n = await read($, bugs)
// In a Button
onPress: () => update($, bugs, (value) => value + 1)
```

The value lasts until the session ends or the user runs `/clear`, `/resume`, or `/branch`.